**Mock interview: what do these models give up on Claude Opus 5.6?**

*Interviewer:* A Messages API service runs on Claude Opus 5 with thinking disabled and a forced tool call. What happens on Claude Opus 5.6?

*Candidate:* Neither is available. Claude Opus 5.6 doesn't let you disable thinking or force a tool call, and its default effort is lower. The team does pay less per token than on Claude Opus 5.

*Interviewer:* Same code, but on Claude Sonnet 5.

*Candidate:* The same two abilities go away and the default effort drops too. The price moves the other way: input and output prices are higher on Claude Opus 5.6 than on Claude Sonnet 5.

*Interviewer:* Claude Opus 4.7 or 4.8?

*Candidate:* Both get cheaper tokens. Among other changes, thinking is always on in Claude Opus 5.6, forcing a tool call is not possible, and the default effort is lower.

*Interviewer:* Which thinking type should a Claude Sonnet 5.5 team search for?

*Candidate:* `between_tools`, since Claude Opus 5.6 rejects it. That team also faces higher input and output prices, a lower default effort and a data retention requirement.

*Interviewer:* Is there a Sonnet model whose default effort matches?

*Candidate:* Claude Sonnet 5.6. It defaults to `medium`, as Claude Opus 5.6 does, and its thinking and tool choice settings carry over. Prices are still higher on Claude Opus 5.6. The team checks the data retention requirement and replaces any Sonnet model that it names as an advisor or a fallback.

*Interviewer:* Are those lists complete?

*Candidate:* No, they are highlights. Each starting model has its own migration checklist.